**I'm new to this and I've got the claude.googleapis.com URL for counting tokens. Which headers do I attach? Is my Anthropic API key one of them?**

On Google Cloud (Anthropic managed), a request to Claude's Token Count API carries three headers, and the credential is a Google Cloud access token in place of `$ANTHROPIC_API_KEY`:

```bash
-H 'Content-Type: application/json' \
-H 'anthropic-version: 2026-10-21' \
-H "Authorization: Bearer $(gcloud auth application-default print-access-token)"
```

The first header says that the body is JSON. The second names the API version, `2026-10-21`. The third is the authentication: your shell runs `gcloud auth application-default print-access-token` and places its output after the word `Bearer`. Keep the double quotes on that last line so the shell performs the substitution. With these headers and a JSON body, the API counts the Message's input tokens without creating the Message.